**Do quoted passages in search result citations use output tokens?**

A response that cites your documents repeats their text, sometimes at length, which raises the question of whether the repetition adds to the output token total. For search results in the Claude Messages API, it does not. When you send content as `search_result` blocks with `"citations": {"enabled": true}`, each resulting citation includes the whole text of the blocks it covers. The field holding that text, excluded from output tokens, is `cited_text` in the `search_result_location` object.